An engineering manager, Owen, is estimating a Windows Zoom client that needs chat now and breakout rooms and captions later. He wonders whether each addition will mean learning a new design from scratch.

In the view of the zoom-meeting-sdk-windows skill, from the partner-built Zoom plugin in Anthropic's knowledge-work-plugins repository, it will not. The skill describes the architecture of the Zoom Meeting SDK for Windows as consistent, with every feature following the same 3-step pattern: get the controller, implement an event listener, then register and use it. Controllers are singletons, meaning one shared instance each, and event listeners use the observer pattern, receiving notifications once registered.

The skill concludes that learning the pattern once lets a developer implement any feature. Owen can have his team read `concepts/sdk-architecture-pattern.md` before the chat work and reuse the same steps afterward.